An updated tokenizer and API breaking changes awaited developers moving off Claude Opus 4.6 in April 2026, which is why Anthropic pointed to its migration guides as a step before upgrading. Pricing stayed at $5 / $25 USD per million tokens (MTok), the Opus 4.6 rate. The destination model, released April 16, 2026 and then Anthropic's most capable for complex reasoning and agentic coding, was Claude Opus 4.7.